**`anthropic[bedrock]` in requirements.txt. Still valid on 1.x?**

Yes. Extras are the bracketed names that pull in optional dependencies, and the `anthropic` Python package keeps the same ones from 0.x to 1.x: `anthropic[bedrock]`, `anthropic[vertex]` and `anthropic[aiohttp]`. Leave the bracketed part as it is and change only the version specifier, in whatever style the file already follows. A range-style line becomes:

```
anthropic[bedrock]>=1,<2
```

The same goes for `[vertex]` and `[aiohttp]`. Regenerate your lockfile afterwards, and remember that 1.x installs on Python 3.10 or newer.